Three results describe a healthy connection check on a Helm install of a Claude Enterprise MCP tunnel: every pod at `2/2` in the `READY` column, your route names on the `relay authenticated` lines, and no `at capacity` line. Those `relay authenticated` lines show that Anthropic accepted the connect token. These commands produce the results, using the default name `mcp-tunnel`, which you swap for your own install name if it differs:

```bash
kubectl -n mcp-tunnel get pods -l app.kubernetes.io/component=gateway
kubectl -n mcp-tunnel logs -l app.kubernetes.io/component=gateway -c tunnel-client --prefix --tail=-1 |
  grep -E "relay authenticated|at capacity"
```